**Support reply: "Our Claude Opus 5.6 stream goes quiet before anything prints"**

*Question.* We stream migration plans to a terminal with the Anthropic Python SDK. On `claude-opus-5-6` the output stalls for a while, and then the reasoning summary appears. Is our loop wrong?

```python
client = anthropic.Anthropic()

with client.messages.stream(
    model="claude-opus-5-6",
    max_tokens=20000,
    thinking={"type": "adaptive", "display": "summarized"},
    messages=[
        {
            "role": "user",
            "content": "Plan a no-downtime move of a 2 TB orders table.",
        }
    ],
) as stream:
    for event in stream:
        if event.type == "content_block_delta":
            delta = event.delta
            match delta.type:
                case "thinking_delta":
                    print(delta.thinking, end="", flush=True)
                case "text_delta":
                    print(delta.text, end="", flush=True)
```

*Reply.* Your loop is correct. It walks every event, keeps those of type `content_block_delta`, and picks a field by delta type: `delta.thinking` for a `thinking_delta` and `delta.text` for a `text_delta`. That is how to show both the reasoning summary and the answer from one stream.

The quiet period is expected on this model. Claude Opus 5.6 and Claude Sonnet 5.6 deliver the thinking summary after the reasoning ends, so there is a pause ahead of it. Any `thinking_delta` events sent during that pause hold an empty string, which means your `print` call may be running with nothing to display.

Keep the `thinking` argument as it is. The `"type": "adaptive"` part enables adaptive thinking, and `"display": "summarized"` asks for a summary of Claude's reasoning. Many models leave the summary out by default: the display setting defaults to `"omitted"` on Claude 4.7 and later models and on Claude Mythos Preview. Without `"summarized"`, the thinking deltas from Claude Opus 5.6 would carry no text.

If the silence confuses your users, print a short waiting message and hold it until the first non-empty delta arrives.